Analytics API keys are the sole route to usage and cost data for a Claude Enterprise parent organization, which doesn't appear in Claude Console and carries no Admin API keys. Centralized Management adds a wider view. An API key with the `read:analytics` scope, created at the parent organization level, can also read usage and cost across the parent's child organizations in one report through the Usage and Cost Analytics API (beta).